At a previous training day, a developer advocate lost the first stretch of the agenda because half the room was still setting up credentials for an outside service. She wants agent exercises that avoid this.

The Claude Agent SDK workshop (anthropics/agent-sdk-workshop, Python SDK) was designed around that failure. Every tool in it is backed by static JSON mock data stored in the repository. There are no external APIs, no third-party keys and no network dependencies beyond the Claude API itself. Attendees still need an `ANTHROPIC_API_KEY` and a connection to the Claude API.

When someone asks whether the exercises carry over to real work, she can answer precisely. In production, the mock implementations would be swapped for real integrations, while the `@tool` contract stays the same. The workshop teaches the pattern, and the JSON data serves as scaffolding.